A platform developer is asked to give each employee individual Claude settings, decided by who signs in. His first idea was a script that generates one full settings file per laptop.

Claude Desktop on third-party (3P) has a delivery model built for this: the bootstrap server. Devices receive a minimal profile that contains only the bootstrap keys, which are `bootstrapUrl` and, optionally, `bootstrapOidc` or request headers. The actual settings live on an HTTPS endpoint that the organization operates. At sign-in, that endpoint returns the user's configuration, and the server keys its response to the signed-in user.

The developer therefore runs the HTTPS endpoint and deploys the small profile in place of hundreds of generated files. When a setting has to change, he changes the server's response, and devices pick it up at the next fetch with no profile push.